A florist hands Claude a list of dates for her wedding-season posts but leaves out the times of day. She asks when they will actually go out.

The canva-creator skill in Anthropic's small-business plugin settles this in its HubSpot staging reference. A post's send time lives in the `scheduledAt` field, and the skill tells Claude to use noon local time in the owner's timezone unless the owner specifies otherwise. Without further instructions, the florist's posts would be set for midday where she is, and naming a different time overrides that default.

The field also has format rules. It is an ISO 8601 timestamp that includes a timezone offset. It must lie in the future relative to the moment of the API call, so a date on her list that has already passed can't be used.